On a hotel chain's booking site, a front-end engineer named Sam has added Zoom's chat scripts and placed his own calls to them at the top of the page's startup code. A reviewer asks whether it is acceptable to call them the moment the page loads.

The `contact-center/web` skill in the partner-built Zoom plugin for Claude, from Anthropic's knowledge-work-plugins repository, treats this timing as a hard guardrail for Zoom Contact Center on the web: "For campaign SDK, gate calls behind `zoomCampaignSdk:ready`." The rule applies to the campaign SDK, which the skill lists for external website embeds under the `zoomCampaignSdk` pattern. Sam's startup calls break it because nothing holds them back. To comply, he moves every campaign SDK call so that it runs only after `zoomCampaignSdk:ready`, instead of running unconditionally at page load.